A fundraiser wants a warm introduction to an executive at a company she has never approached. She needs background on the company and the person, and some sense of how strong her firm's ties to them are.

The Affinity plugin for Claude, which brings a firm's Affinity data into Claude, lists six tools whose names concern companies, people and the user. Two are named for companies: `get_company_info` and `get_company_list_entries`. Two parallel tools are named for people: `get_person_info` and `get_person_list_entries`. The tool `get_current_user` is named for the current user, and `get_relationship_strengths` for relationship strength. The plugin's listing in the Claude marketplace says that users can search contacts, companies and deals, and that every relationship scored by the user's firm is available directly in the conversation.